**Claude for Government release 2026.09.08.1: web fetch fix for Code sessions**

Release 2026.09.08.1 of Claude for Government fixed a web fetch failure in Claude Desktop's Code sessions. On networks that block `api.anthropic.com`, fetching a page had been failing. With the fix, Code sessions stopped contacting that host before fetching a page. The change takes effect on Claude Desktop 1.37937.0 or later, and only after a restart.